**Recipe: routing requests by output length in Python (Claude Opus 4.7)**

Output length decides which Claude API route a Claude Opus 4.7 request can take. The synchronous Messages API stops at 128K output tokens. The Message Batches API goes up to 300K, as a beta that requires the `output-300k-2026-03-24` beta header. This plain Python helper makes the choice without calling any SDK, and it assumes a model whose synchronous cap is 128K.

```python
LONG_OUTPUT_BETA = "output-300k-2026-03-24"

LONG_OUTPUT_MODELS = {
    "Claude Opus 5.5", "Claude Opus 5", "Claude Opus 4.8",
    "Claude Opus 4.7", "Claude Opus 4.6",
    "Claude Sonnet 5.5", "Claude Sonnet 5", "Claude Sonnet 4.6",
    "Claude Haiku 5.5",
}

def choose_route(model_name, output_tokens):
    if output_tokens <= 128_000:
        return "Messages API", None
    if output_tokens <= 300_000 and model_name in LONG_OUTPUT_MODELS:
        return "Message Batches API", LONG_OUTPUT_BETA
    raise ValueError("Split the job into smaller outputs")

print(choose_route("Claude Opus 4.7", 210_000))
# ('Message Batches API', 'output-300k-2026-03-24')
```

The set holds the nine models for which the header lifts the batch limit to 300k tokens: five Opus versions, three Sonnet versions and Claude Haiku 5.5. Its entries are display names. The request itself carries a model ID, which for Claude Opus 4.7 on the Claude API is `claude-opus-4-7`. That same unprefixed ID selects the model on Microsoft Foundry, Claude Platform on AWS, and both the Google-managed and Anthropic-managed Claude Models on Google Cloud.

Batching changes the bill too. Claude Opus 4.7 charges $5 per million input tokens and $25 per million output tokens, and the Batch API takes 50% off both. The 210,000-token output in the example costs about $2.63 at the discounted $12.50 rate.